**Replay after `thread_not_found`**

Replay restores a message thread (Claude API beta) after a continue request returns the 404 code `thread_not_found`:

1. Remove `cache_control` breakpoints from earlier messages in your own copy of the conversation.
2. Send the full conversation in a new create request with `system` and `tools`, omitting a response that stopped with `schema_enforcement_failed`.
3. Continue from the new response `id`.

In this Python SDK example, which uses no tools, `history` is your cleaned copy:

```python
replayed = client.beta.messages.create(
    model="claude-opus-5-6",
    max_tokens=1024,
    system="You are a support agent for Acme. Keep replies short.",
    messages=history,
    thread={"type": "create"},
    betas=["message-threads-2026-08-12"],
)
```